The threat research group at a firewall management vendor has mentioned, only in passing, that it may apply to Anthropic's cybersecurity access program next year. Meanwhile, the platform admin is one meeting away from connecting the staff's Claude organization to the customer-facing one.

Those two plans interact. The connection is the link that lets an internal organization (the separate organization for staff use of Claude) get Enterprise Frontier Safeguards (EFS), which is in beta. Linking can rule out some access levels of the Cyber Verification Program, and the link can't be undone, whether the internal organization is newly created or already existed.

A company that plans to apply for one of those access levels should ask its Anthropic account team before linking. Here, the admin should find out which level the researchers have in mind and raise it with the account team first.